Lena administers a lab with Ubuntu desktops, Fedora workstations and a few Alpine boxes. She installs all other software through each system's own package tool and would like Claude Code to arrive the same way, not through a downloaded shell script.

Claude Code publishes repositories for three Linux package managers: apt for Debian and Ubuntu, dnf for Fedora and RHEL, and apk for Alpine Linux. Every one is signed with the Claude Code release signing key, which Lena should verify before trusting it.

Each repository has two channels. The `stable` channel serves a version that is typically about one week old and skips releases with major regressions; it fits most users. The `latest` channel serves every release as soon as it ships. Lena points the lab at `stable`, bearing in mind that package manager installations do not auto-update through Claude Code and get updates through normal system upgrades.